"Adversity feature" is the central term of the Adversity Response Planning skill in Anthropic's Bio-Research plugin. The skill likens it to a "rock garden" on a mountain bike trail. The comparison expresses a mindset in which adversity in a research project is not an obstacle but an opportunity to develop skill and to improve the project. The skill states its core principle as "Capitalize on the 'adversity feature'".